Live sharing in Claude Data stays off by default on Enterprise plans, even though the feature is generally available. There is one carryover from the beta: organizations that turned live sharing on during that period keep it on. The feature lets people in an organization open a shared dashboard and see results from the sharer's connections, even without access to the data source. Team plans have the opposite default, with live sharing on.